**Top-level effort: up or down, the conversation is rewritten**

Top-level effort, the effort setting on the request as a whole, invalidated most of a cached conversation when it changed partway through Anthropic's October 20, 2026 test on the Claude Messages API (5-minute cache, adaptive thinking, no tools). The 20,000-token system prompt, which had its own cache breakpoint, was still read, while the other 81,000 tokens were written again. Direction made no difference: Claude Fable 5.1 and Claude Sonnet 5.5 moved to `low`, Claude Opus 5.5 and Claude Haiku 5.5 moved to `high`, and all four showed this split.